**I granted our repo to the channel, so Claude should already have the code loaded whenever someone tags it, right? People ask "why is the build failing" and it doesn't seem to know the codebase.**

That assumption is the problem. In Claude Tag, granting a GitHub repository to a Slack channel makes the repository available to clone. It doesn't put the code into sessions. The code enters a session only once a request names the repository.

Have people say which repository they mean, for example:

```
@Claude read the README in acme/billing-service and explain how the build runs
```

If naming the repository in a new thread still fails, the next thing to check is whether the GitHub App installation covers it.